To get ahead of an upgrade, a developer on a hotel chain's concierge agent considers editing one settings line on the live Kubernetes servers now, so that old and new files match. The line selects how the servers work with the company's home-built permissions service.

In self-hosted Claude Managed Agents, that line has to differ between releases. It applies when your own authorization service (policy engine) replaces the built-in roles. The old release accepts only `auth.server/authorizer@v1`, and release 0.20.0 doesn't start with `@v1`.

Leave the running release's files alone. In the new release's settings, which are under `server.config` on Kubernetes, make this change:

```text
From: auth.server/authorizer@v1
To:   auth.server/authorizer@v2
```

Update the authorization service's rules for the 0.20.0 action names before upgrading the servers too, since old rules can silently grant more access than intended.